To see how a company is owned and which entities are related to it, a finance or credit team can ask Claude for the company's ownership structure and related entities. This use is titled "Analyze ownership and corporate linkage" in the Claude marketplace listing for D&B Finance Analytics, the product that makes the request possible for teams that hold its license.